**Can a Claude Managed Agents deployment stick to version 4 of my agent, or does it only take an ID?**

It can name the version. On a CreateDeployment request, `agent` accepts the same shapes as on CreateSession: a string ID, a `{type: "agent", id, version}` object, or the `agent_with_overrides` object. Both `agent` and `environment_id` are required. The request also takes `name`, `async_tools`, `initial_events` and `schedule`, and the deployment fires sessions from that configuration.

```json
{
  "name": "Weekly report",
  "agent": { "type": "agent", "id": "agent_abc123", "version": 4 },
  "environment_id": "env_abc123",
  "async_tools": { "type": "enabled" },
  "initial_events": [
    { "type": "user.message", "content": [{ "type": "text", "text": "Write the weekly report." }] }
  ],
  "schedule": { "type": "cron", "expression": "0 20 * * 5", "timezone": "America/New_York" }
}
```

The beta SDK method in Python and TypeScript is `client.beta.deployments.create`.